A team that wants to call the Claude API without storing a long-lived secret in its CI system can rely on the identity provider it operates today. AWS IAM, Google Cloud, and any standards-compliant OpenID Connect (OIDC) issuer can supply short-lived tokens that the workload authenticates with, which removes the work of creating and rotating static secrets along with the chance of leaking one. The Claude Platform feature that does this is Workload Identity Federation, abbreviated WIF.